**Briefing: how the oncall-kit stages its rollout**

Anthropic's oncall-kit is an unmaintained reference implementation that puts Claude in a team's incident channel. Its oncall-setup skill brings standing work, called routines, online in a fixed sequence and ties promotion to evidence.

**Order.** In Phase 4 (Install), Claude fills `templates/routines.md` with real channel names, cadences and bindings from `STACK.md`, the file mapping capabilities to the team's connected tools. The read-only handoff comes first. The morning sitrep, also read-only, follows if the team chose it. Alert investigation, which posts diagnoses, is third. Weather is last; it is opt-in, event-gated, and generated only if chosen in Interview block 8.

**What is absent.** No detection routine exists. The team's deterministic alerting keeps that job, and for a service launching without alerts Claude proposes starter rules per `templates/routines.md`.

**Live or shadow.** The handoff is a read-only weekly report, so it goes live immediately. For the alert-watch routine the skill recommends a shadow period, in which diagnoses go to a review channel or thread and get graded every day. Shadow ends on "evidence, not the calendar". The shadow-exit bar in `eval/replay.md` governs promotion to live and covers the quiet channel, where too few alerts means extending shadow, not promoting.

**A second route into shadow.** Phase 3 (Validate) replays held-out incidents that the playbooks were not built from. After a failed replay, Claude applies the proposed playbook diffs under human review and runs again on fresh holdouts, and the bar is never lowered. A thin-history team can run out of holdouts this way. It then enters shadow with the alert-watch routine in review-only mode, and it does not re-test on incidents its playbooks have already seen.